**Paying a tenth or less for repeated context**

An agent loop on the Claude API can resend its conversation every few seconds and pay at most a tenth of the input price for the repeated part, with the exact read price depending on the model. Only what a turn adds is charged at the write rate of 1.25x the input price, and the repeated prefix is also processed faster. Prompt caching provides this. Its 5-minute default lifetime comfortably covers turns that are seconds apart, though the context is still sent each time.